**Q: Some of our old leases are terrible scans. I figure the corporate-legal tabular-review skill gives its best guess at the clause and marks it answered anyway?**

No, the skill rules that out. Under the tabular-review skill in Anthropic's claude-for-legal repository, a sub-agent that cannot locate and copy the exact text must set the cell state to `needs_review`, set `value` to null and put `quote_unavailable: <reason>` in `notes`. OCR garbage is one of the listed cases. The others are a truncated document, a provision that is implied but not written, and a heading that is visible while its body is not loaded. The skill states: "It is NEVER acceptable to set `state: answered` with a composed or reconstructed quote."